A CI job that deploys agents and vaults needs different rights from one that edits federation issuers or workspaces. Both use Workload Identity Federation with the beta `anthropics/anthropic` Terraform provider on the Claude API, and the scope follows the resource kind. For the organization job, a federation rule has to be made in the Claude Console, which alone can create it, and aimed at a service account with `organization_role` set to `admin`. That rule's scope is `org:admin`. For the Managed Agents job, the federation profile carries `workspace:developer`.